A university IT architect, Lena, already maintains one login system for all staff. Departments are now adopting AI assistants that reach internal tools through the Model Context Protocol (MCP), and she does not want to build a second identity system just for them.

SEP-990, an MCP proposal created on 2025-06-04 that has reached Final status, addresses her case. It describes an extension for secure and interoperable authorization of MCP clients within corporate environments, and it leverages the enterprise identity infrastructure that is already in place. In its flow, the user logs in to the MCP client at the identity provider (IdP), and the IdP evaluates policy before issuing a token called an ID-JAG that leads to an MCP access token.

MCP clients opt in to this profile. SEP-990 is a historical record, so Lena should confirm requirements in the current MCP specification and its changelog.